An IT administrator at a veterinary clinic network copies two lists by hand every month for a security check: the network addresses permitted for Claude Enterprise, and the connectors that the organization has. A developer offers to automate both and expects to need a separate permission for each.

If the job's Enterprise Admin API key holds `read:org_audit`, the read-only scope meant for security audits, both lists are already covered. The scope includes every `GET` endpoint of the Connectors API and the read endpoint of the IP allowlist. Both sets of endpoints are in beta.

The coverage stops at reading. Replacing the allowlist takes `write:ip_allowlist`, and approving or denying connector requests takes `write:connector_requests`. Only the primary owner can create a `read:org_audit` key, and where the Compliance API is enabled, that key also reads members' chats, files, projects, artifacts and session transcripts.